**Picking a different voice for Claude on a computer**

A user chooses among several voices the first time they start Claude's voice mode, and the options differ because every language has voices of its own. That choice can be revisited later on the web and desktop. One click on a voice plays a sample, and a second click ends it. The options sit under Voice settings in Settings > Capabilities, with Settings > General as the place to look if Voice doesn't appear there.